During a long session, a game-studio developer's tool server gained a new tool, yet her Python chatbot never offers it. She built the chatbot from the Python Model Context Protocol (MCP) client tutorial (docs version 2026-07-28), and this behavior is expected. That client lists the server's tools once, when it connects, and does not follow later changes. Inside `connect_to_server`, where `self.client` is the SDK's `Client` connection, it runs:

```python
response = await self.client.list_tools()
self.tools = [
    {"name": tool.name, "description": tool.description, "input_schema": tool.input_schema}
    for tool in response.tools
]
```

Each tool in `response.tools` becomes a dict with its `name`, `description` and `input_schema`. Because `self.tools` is filled only at connection time, it reflects the tools the server had at that moment, and the tool added afterward is missing from it.